Fixed headers on an Inference hooks request (Claude Enterprise only) are the same for every `POST` that Anthropic sends to your AI security server:

```
Content-Type: application/json
User-Agent: anthropic-dlp/1
Accept-Encoding: identity
```

Any custom request headers that the administrator configured travel alongside them. The `webhook-*` signature headers are conditional: they are included only after the organization has a signing secret.